**Bringing up the containers and knowing when to stop watching**

With the release archive extracted and `.env` in place, a self-hosted Claude Managed Agents stack still has to be built and launched. From the `compose` directory, `docker compose up --build -d` does both. The signal to wait for next is `msg="cma-server listening"` in the server's log, which you follow with `docker compose logs -f cma-server` and leave with Ctrl+C after the line shows up.